# `ConfigChangeHookInput` in the TypeScript Agent SDK

`ConfigChangeHookInput` is the input type attached to the `ConfigChange` hook event in the TypeScript Agent SDK (`@anthropic-ai/claude-agent-sdk`). Its required `source` field has five permitted values: `"user_settings"`, `"project_settings"`, `"local_settings"`, `"policy_settings"` and `"skills"`. A string `file_path` may accompany it but is optional. Everything else on the object comes from `BaseHookInput` and the literal event name.

```typescript
type ConfigChangeHookInput = BaseHookInput & {
  hook_event_name: "ConfigChange";
  source:
    | "user_settings"
    | "project_settings"
    | "local_settings"
    | "policy_settings"
    | "skills";
  file_path?: string;
};
```